The site trust.anthropic.com is where Anthropic publishes a current list of its subprocessors. Anthropic updates the published list as the subprocessors change. The address appears in the Claude Science product guide, in the chapter of frequently asked questions for CIOs and IT leaders, as the answer to the question "Who are the subprocessors?"